A custom tool's `permission_policy` is not retained when an update resends the tool without it. In Claude Managed Agents (beta), this holds for agent updates and session updates alike: the tool's policy goes back to `always_allow`. Java and PHP name the field `permissionPolicy`, while C# and Go name it `PermissionPolicy`. Code that reads the tools and then submits them again should verify that the outgoing request still contains the field for each custom tool.